In tool use on Claude Platform, the decision to call a tool belongs to Claude. Claude compares what the user asked for with each tool's description and determines from those two inputs whether a call is warranted. What Claude then produces is a structured call rather than the execution itself. For a client tool, the developer's application executes that call. For a server tool, Anthropic executes it.